**I'm fairly new to ad measurement and not sure our "conversions" count what the business cares about. How does Automations.app's Ads Reporting & Optimization plugin check that?**

Its ads-conversion-event-qa skill is aimed at conversion event QA, meaning quality checks on conversion events. Claude is told to take the business milestone and map it to the exact platform event and the exact first-party event. After that mapping, the skill has Claude distinguish four things: initiation, successful completion, test traffic and unique conversion. Starting an action and finishing it successfully are thus treated as different, and test traffic and unique conversions are each identified separately. Like the plugin's other skills, it is read-only.